**Is removing the remaining task budget from the summary call enough?**

*I know `output_config.task_budget.remaining` isn't allowed on a compaction request. I strip it there and put it back for normal turns. Good?*

Only half. With on-demand compaction on the Claude API (beta `compact-2026-09-04`), that field returns a 400 in two places: on the compaction request, which carries `"compaction": {"type": "summarize"}`, and on any request that carries the `compaction` block, the signed summary the API returns. Once you adopt the block, it stays first in `messages` on every later request, so your normal turns fall under the restriction too. Make the request builder omit `output_config.task_budget.remaining` whenever the request has the `compaction` field or its history contains a `compaction` block.